**Q: My host allowlist keeps growing. Is there anything that commonly ends up on it but doesn't belong?**

Two categories can come off. In a Claude Managed Agents (beta) cloud environment with `limited` networking, the files, memory stores, and GitHub repositories that you attach stay available to the agent whatever `allowed_hosts` contains. Work that your own application performs needs no entry either.

Take a support agent that reads a ticket, looks up the order, reads the help center, and drafts a reply. Your application runs the order lookup, so that step needs no host. The only entry required is the help center that `web_fetch` reads, such as `help.example.com`.